**Claude won't approve, but the author may be enough**

A pull request that touches `REVIEW.md` can get no approval from Claude and still meet its human requirement through the author alone. That combination arises in Claude Approvals when the rule for protected files tells Claude to comment and asks for a single person. To need someone else, exclude authors in that same rule:

```yaml
verdict: { claude: comments, seats: [{ count: 1, from: [humans, "!pr/authors"] }] }
```

The setting that leaves the author sufficient is `verdict: { claude: comments, seats: 1 }`.